**Pitfall: `tool_addition` with a reference to an undeclared tool**

A `tool_addition` block whose `tool` is a `tool_reference` cannot bring a brand-new tool into a Claude API conversation. In the mid-conversation tool changes beta (header `inline-tools-2026-09-15` or `mid-conversation-tool-changes-2026-07-01`; not on Claude Sonnet 5), the referenced name has to match a tool declared in `tools[]` up front. This Python block is valid only if `get_forecast` was declared there:

```python
{"type": "tool_addition", "tool": {"type": "tool_reference", "name": "get_forecast"}}
```

When the tool should start hidden from the model, its declaration also sets `"defer_loading": True`.